`com.google.auth.oauth2` is the package that contains `GoogleCredentials`. Java code written with the Anthropic Java SDK, the library for calling Claude, imports the class from there whenever it needs it. The prefix differs from the `com.anthropic` packages that hold SDK types such as `AnthropicClient`, so the import line starts with `com.google`.

```java
import com.google.auth.oauth2.GoogleCredentials;
```